People keep the ability to edit, in claude.ai, which GitHub repositories Claude can write to and which it can only read. The entries live in two lists on a Claude Tag Bundle, returned as `repositories` and `read_only_repositories` by the beta Claude Tag API for Claude Enterprise organizations. An admin who manages them from code might look for a setting that shuts off those edits. The lists can't be locked, and they stay editable in claude.ai even after the organization chooses to limit manual changes.